Controlling exactly which data an AI system can reach, and then governing what happens after that, is the job that teams give to one AI security vendor on the Claude Marketplace, according to that vendor's own listing. The vendor is Cyera, and the phrase it uses for what it is building is "the trust layer powering enterprise AI transformation."